**Our org has a ZDR agreement, and my web app's front-end calls to the Claude API keep failing as cross-origin requests. Did I misconfigure something?**

The rejection is expected. Organizations with a zero data retention (ZDR) arrangement can't call the Claude API straight from a browser, because the API rejects their cross-origin (CORS) requests.

The fix is to change where the call originates. Have the page in the browser talk to a back end that you run, let that back end send the request to `api.anthropic.com`, and pass the result back to the page. That is the route a web application uses to reach the Claude API under ZDR.